Adding the Zoom Video SDK to a Flutter app takes one dependency entry and one command, according to the setup guide in the Video SDK skill of the Zoom plugin for Claude. The entry goes under `dependencies` with a caret in front of the chosen version, and running `flutter pub get` afterwards installs it. The package that the entry names is `flutter_zoom_videosdk`:

```yaml
dependencies:
  flutter_zoom_videosdk: ^<version>
```